Claude Platform OAuth (beta) has four endpoints on `auth.claude.com`, and it works alongside the Claude API host.

| Endpoint | URL |
| --- | --- |
| Authorization (the approval page) | `https://auth.claude.com/oauth/authorize` |
| Pushed authorization request (PAR) | `https://auth.claude.com/v1/oauth/par` |
| Token | `https://auth.claude.com/v1/oauth/token` |
| Revocation | `https://auth.claude.com/v1/oauth/revoke` |
| Claude API | `https://api.anthropic.com` |

The Claude API host handles user profiles and the requests that bill a customer. Of the four OAuth paths, only the authorization path has no `/v1` segment.